Containment proofs, in Anthropic's claude-quickstarts openshell-policy project, show that a sandbox's NVIDIA OpenShell policy allows nothing beyond its ceiling, the signed boundary policy. The project's ISSUES.md says these proofs are unaffected by OpenShell extending binary rules to child processes, the behavior by which an unlisted process uses a rule's endpoints through a listed ancestor. Its reasoning is that both policies in a proof are read the same way. What the behavior does change is how a rule should be written.